A review step can hit its limit earlier than expected when command checks are done by Claude Code's own classifier instead of on the server. In that case the classifier's requests are billed, and they add to both the caps and the cost attributed to the comment. This matters for the claude-quickstarts pull request review crew (`pr-review-crew/`) because auto mode, which performs these checks, is the mode it runs in.